Searching Slack, querying files, researching the web, and producing a report are all possible when Claude runs work automatically on a schedule, because that work draws on the connected tools, skills, and installed plugins an ordinary Claude Cowork task would have. Linked accounts in Personal Finance are the exception and stay out of reach. This combination of abilities and limits describes scheduled tasks, a Cowork feature on the paid Claude plans.